Ana removed a git worktree, a separate fresh checkout of her repository, after finishing a feature with Claude Code. Then she remembered that its `.env` file held values git never tracked.

The place to check is `~/.claude/file-history/<session>/`. Its main purpose is checkpoint restore: Claude Code stores snapshots there of files as they were before Claude changed them. Starting with v2.1.359, the directory also receives copies of some gitignored `.env` files from worktrees that were removed. Only some are copied, so Ana's file may or may not be present, and earlier versions don't make these copies.

Two limits apply. Everything in the directory is plaintext, so any copied `.env` values are readable there. The contents also expire: Claude Code deletes them after `cleanupPeriodDays`, which defaults to 30 days.